**Fetching the content of a file from the Claude API**

Retrieving the file itself from the Claude API takes a `GET` request whose path holds the file's ID followed by `/content`.

```http
GET /v1/files/{file_id}/content
```

Leaving off the `/content` suffix changes the request: `GET /v1/files/{file_id}` retrieves the file's metadata. The version with the suffix is the Download File operation of the Files API, which is in beta.